Every quarter, the finance lead at a biotech lab asks for a roster of everyone in the lab's Claude Enterprise (claude.ai) organization, and a developer has been copying names from a settings screen by hand. The Claude Admin API provides that roster: `GET /v1/organizations/users` returns the organization's members, with the most recently added first. The call needs an Enterprise Admin API key that holds the `read:members` scope.

With `ANTHROPIC_API_KEY` set to that key, the Python SDK looks like this:

```python
client = anthropic.Anthropic()

users = client.organization.users.list(limit=20)

for user in users:
    print(f"{user.id}: {user.email} ({user.role})")
```

The SDK fetches further pages during iteration, so `limit` sets the page size and the loop covers the whole roster. The latest additions print at the top.